# Worked Example: Five Cards on Contracts

A student using the `law-student` plugin from Anthropic's anthropics/claude-for-legal repository types, "let's do 5 cards on Contracts." The plugin's flashcards skill handles this request with its `--session <n>` mode, a focused run of N cards. Running `/law-student:session Contracts 5 --flashcards` leads to the same mode. The flag is one of five in the skill's argument pattern, `[subject] [--generate | --drill | --review | --stats | --session <n>]`, and the skill is also meant to respond to phrases such as "quiz me on cards", "drill flashcards" and "make flashcards from", or to a wish to memorize rules.

**Choosing the cards.** If `study-plan.yaml` exists, the skill reads its `session_history` for Contracts. Cards previously marked wrong come first, due cards second and new cards last.

**Running them.** The five cards appear one at a time, following the `--drill` flow. The skill shows the question, waits for the student's answer, reveals the card's answer and takes a self-assessment. It then updates the card's bucket (the group reflecting how well the card is known) and its next review date.

**Recording the result.** Suppose the student gets three right, one partly right and one wrong, and the trouble is the parol evidence rule. The skill appends an entry like this to `session_history` in `study-plan.yaml`:

```yaml
session_history:
  - date: 2026-05-08
    subject: Contracts
    type: flashcards
    n_cards: 5
    right: 3
    partial: 1
    wrong: 1
    stuck_topics: [parol-evidence-rule]
```

Had there been no `study-plan.yaml`, the results would have gone to `~/.claude/plugins/config/claude-for-legal/law-student/session-history.yaml`.

**Following up.** The student can later browse the Contracts deck by bucket with `--review`, or run `--stats` for a progress snapshot that flags stuck cards for verbal drill.